Both Claude Opus 5.6 and Claude Sonnet 5.6 launched on December 21, 2026, on six platforms. The list at launch was the Claude API, Amazon Bedrock (`bedrock-runtime`), Claude Platform on AWS, Claude Models on Google Cloud (Anthropic managed), Claude Models on Google Cloud (Google managed), and Claude in Microsoft Foundry. The model IDs are `claude-opus-5-6` and `claude-sonnet-5-6`. For Claude Opus 5.6, anyone using a cloud platform should also check that they meet its data retention requirement.